Customer-managed encryption keys (CMEK) on Claude Enterprise might not cover features in beta or research preview, and such features can break in organizations that use CMEK. Anthropic publishes a list of features that CMEK turns off or changes, with entries such as Claude in Slack and Code Review. That list is not exhaustive, and Anthropic advises reviewing it with your team before setting up CMEK.